# The `/feature-dev` Command: Definition and Design

The Feature Development Plugin, kept in the GitHub repository anthropics/claude-plugins-official, defines its `/feature-dev` command in the file `plugins/feature-dev/commands/feature-dev.md`. That file is a prompt addressed to Claude, and it opens with this front matter:

```
---
description: Guided feature development with codebase understanding and architecture focus
argument-hint: Optional feature description
---
```

Because the argument is optional, a developer can run the command with or without a feature description. Whatever is supplied enters the prompt through the `$ARGUMENTS` placeholder, on the line `Initial request: $ARGUMENTS`.

The prompt lays out seven phases to be followed in sequence: Discovery, Codebase Exploration, Clarifying Questions, Architecture Design, Implementation, Quality Review and Summary. Behind that order is one method: learn the codebase deeply, raise every underspecified detail, design elegant architectures, and only then write the implementation.

Five core principles precede the phases. Claude is instructed to ask clarifying questions; to read and comprehend existing code patterns before acting; to read the files that its agents identify as most important; to favor simple, elegant code that is readable, maintainable and architecturally sound; and to track all progress with TodoWrite, which it uses for the todo list.

The first principle is spelled out in the most detail. Ambiguities, edge cases and underspecified behaviors are to be met with specific, concrete questions instead of assumptions. Timing is part of the rule: the questions belong after the codebase is understood and before any architecture is designed, which is why Clarifying Questions sits between Codebase Exploration and Architecture Design. Claude is also told to hold off on implementation until the user has answered.